**Q: Reading a Notion page through the API, I hit a block typed `unsupported` with an empty payload, plus a `link_preview`. What are these, and can I recreate them on another page?**

Both are read-only. The Notion API reference in the notion-api skill of Anthropic's claude-tag-plugins repository describes `unsupported` as a placeholder with the payload `{}` that stands in for a block type the API can't represent, such as some templates, buttons and AI blocks.

A `link_preview` block has the payload `{url}`, so you can read the address it holds, but the block cannot be created via the API. A script that copies a page's blocks has to treat these two types separately from ordinary content such as paragraphs.